Enterprise Data Controls and Enterprise Frontier Safeguards (EFS, in beta) differ mainly in where Sealed Safety Data is stored. EFS writes it to storage that the customer owns, which makes EFS Zero Data Retention (ZDR). Enterprise Data Controls leaves the workspace on Anthropic-managed storage. On Claude Platform, an organization using Enterprise Data Controls can still use a customer-managed key and turn off Anthropic Human Review, for additional control over its data.